**Q: I'm new to the Zoom plugin for Claude. As I understand it, there's no special Zoom tool that tells me what tools exist, and I should ask through MCP itself. Is that right?**

Yes. According to the tool reference in the Zoom plugin (`partner-built/zoom-plugin` in anthropics/knowledge-work-plugins), discovery on the bundled Zoom MCP servers happens through the MCP protocol's `tools/list` call, not through a dedicated Zoom utility tool. The live `tools/list` response is the authoritative source for the current list of tools and for their schemas, meaning the parameters each tool accepts. Whenever you need to confirm whether the tool list has changed, run `tools/list` again and go by what it returns.